Choosing between model-directed reasoning and no reasoning in a Go call to the Claude API comes down to which pointer is filled in. The address of an adaptive config gives adaptive thinking, where Claude sets its own amount of reasoning. The address of an empty `anthropic.ThinkingConfigDisabledParam`, placed in `OfDisabled`, turns thinking off, an option unavailable on Claude Opus 5.5, Claude Opus 5.6 and Claude Sonnet 5.6. In the Anthropic Go SDK either pointer goes into an `anthropic.ThinkingConfigParamUnion`, assigned to `Thinking` on `anthropic.MessageNewParams`.

```go
adaptive := anthropic.ThinkingConfigAdaptiveParam{Display: anthropic.ThinkingConfigAdaptiveDisplaySummarized}
// inside anthropic.MessageNewParams:
Thinking: anthropic.ThinkingConfigParamUnion{OfAdaptive: &adaptive},
```